**Q: Our developers have always landed on Opus 4.7 after logging in to the Claude apps gateway. I assume that stays put when they update Claude Code?**

That holds only before Claude Code v2.1.352. Developers who sign in to the Claude apps gateway through `/login` start on Opus, as they do on Claude Enterprise plans, but the version depends on their Claude Code release. Before v2.1.352 it is Opus 4.7. From v2.1.352 on, the default is the newest Opus that the gateway offers, and the `sonnet` alias points to the newest Sonnet.

Check two things before developers update: that your policies allow the newest Opus and Sonnet the gateway offers, and that your provider account allows them as well. The alternative is to pin other versions. If you do neither, requests can fail after the update.